**Where the event subscription gets switched on**

Dmitri is building a booking tool for a language school. He has written an endpoint that accepts Zoom's notifications, and he is now hunting for a call to make after each new lesson that tells Zoom to start sending events for it.

According to the Zoom plugin for Claude, in its guide "Meeting + Webhooks + OAuth Refresh Orchestration", that step belongs somewhere else. A webhook setup has two halves. The receiver implementation lives in the app's code, and Dmitri has already written that. The actual Zoom event subscription is configured at the Marketplace app level.

The guide warns against modeling subscription enablement as a per-request runtime API step, with one exception: when Zoom exposes a product-specific admin API for that exact surface. Absent such an API, Dmitri leaves the step out of his booking code and sets up the subscription on his Marketplace app.